Bubble evaluated multiple model providers before choosing Claude for the AI agent in its no-code platform. It had three priorities: reasoning quality, low latency so the agent could keep pace with users building in real time, and user control, with the agent surfacing its plan and users approving changes before they are applied. Zachary Tessler, AI Engineering Lead, called reasoning quality "a top consideration" that helps decompose complex and potentially ambiguous requests into discrete actions.